# Worked example: finding out why a Claude Code plugin's changes don't appear

Priya is building `review-kit`, a Claude Code plugin with a subagent, a `PostToolUse` hook (a hook is configuration that matches an event) and an MCP server defined in `.mcp.json`. She starts a session with it loaded:

```bash
claude --plugin-dir ./review-kit
```

She then adds the subagent and sees no sign of it, so she follows the standard order of checks: `claude plugin validate <path>` in the shell, `/reload-plugins` in the session, the **Installed** and **Errors** tabs of `/plugin`, and finally `claude plugin list` back in the shell.

After validating and reloading, she opens **Errors** and finds an entry in the form `<component> path not found: <path>` that names `agents`. The `agents` path in her manifest, `.claude-plugin/plugin.json`, points at a directory she never created. Either correcting the path or creating the directory resolves this error. Her path is the one she intended, so she makes the directory, moves the agent file into it, and runs `/reload-plugins` again. For the fourth check she includes her plugin explicitly:

```bash
claude --plugin-dir ./review-kit plugin list
```

Two components remain, and each has its own test. For the MCP server, she runs `/mcp` in the session. It lists the server as connected, which is how a healthy server appears.

The hook needs its event to occur. Priya turns on debug logging, asks Claude to edit a file so that the `PostToolUse` hook is triggered, and reads the debug log.